Claude Opus 4.6 scored 78.3% on MRCR v2, according to Anthropic, which called the result the highest among frontier models at the 1M-token context length. Anthropic cited the score when announcing general availability of 1M context, reasoning that a million tokens of context only matters if the model can recall the right details and reason across them.